# Troubleshooting: a control in the Claude Code VS Code extension is not where you expected

**Symptom.** A colleague tells you to click a gear icon, a trash icon or a **Compact** button in the Claude Code extension for VS Code, and your window has no such control.

**Likely cause.** You and your colleague may be looking at different designs. The extension's **New Look** setting changes the design of the chat panel and the sessions list, and several tasks use different controls depending on whether it is on.

**Diagnosis.** Type `/` in the prompt box. If the list includes **Turn off new look**, New Look is on in that window.

**Resolution with New Look on**

- Compacting the conversation takes two clicks: first the context indicator, then **Compact**.
- Past conversations open from the **Session history** button on a conversation's editor tab.
- Right-clicking a session offers **Move to Group...** for adding it to a group.
- A plugin's row in `/plugins` has **More actions > Configure options** for configuration and **More actions > Uninstall** for removal.

**Resolution with New Look off**

- Clicking the context indicator is all it takes to compact the conversation.
- The **Session history** button on a conversation's editor tab opens past conversations. If that button is missing, use the sessions list.
- A session's right-click menu offers **Add to group** or **New group from session**.
- In `/plugins`, the gear icon on a plugin's row configures it, and the trash icon uninstalls it.